**Q: An MCP tool's annotations describe it as perfectly safe. I can take that at face value, can't I?**

That depends on where the description came from. In the Model Context Protocol (MCP), descriptions of tool behavior, annotations included, should be considered untrusted unless they were obtained from a trusted server. If you don't trust the server, don't trust what it says about its tools.

This guidance belongs to MCP's Tool Safety principle, which holds that tools represent arbitrary code execution and must be treated with appropriate caution. The same principle requires hosts, the LLM applications that initiate connections, to obtain explicit user consent before invoking any tool.